**The Zoom App Marketplace developer portal**

The Zoom plugin is a partner-built Claude plugin in Anthropic's knowledge-work-plugins GitHub repository, made for planning, building and debugging Zoom integrations. Its general skill carries a reference file, `marketplace.md`, on navigating the Zoom App Marketplace developer portal. That file describes the Marketplace, at marketplace.zoom.us, as the place where developers create, configure and publish Zoom apps.

By the reference's account, a new app begins with five moves. The developer visits marketplace.zoom.us, signs in with a Zoom account, clicks **Develop → Build App**, picks an app type and then configures the app's settings.

Build App is one of three sections in the portal's Develop area. It creates new apps, while Manage is for editing apps that already exist. The third, Logs, displays API and webhook logs.

The configuration of an individual app is divided into four sections, each with a separate job:

- **App Credentials** holds the SDK Key/Secret and the Client ID/Secret.
- **Scopes** is where the app's OAuth permissions are configured.
- **Feature** enables the Meeting SDK, the Video SDK and Webhooks.
- **Activation** makes the app installable.

The two groups of sections connect in practice. Webhooks, for example, are switched on under Feature in an app's configuration, but the logs for them are viewed under Logs in the Develop area. Likewise, an app is created through Build App, edited later through Manage, and made installable through Activation.